**Q: I've been hunting around the Python SDK for the method that reports spend per claude.ai project. What's it called, and what arguments does it take?**

It's `client.beta.organization.analytics.cost.list(...)`, part of the beta Usage and Cost Analytics API reporting for Claude Enterprise organizations. Pass `starting_at`, `ending_at`, `group_by` and `limit`:

```python
client = anthropic.Anthropic()

rows = client.beta.organization.analytics.cost.list(
    starting_at="2026-11-01T00:00:00Z",
    ending_at="2026-12-01T00:00:00Z",
    group_by=["claude_project_id", "tags.claude_project[cost_code]"],
    limit=1000,
)

for row in rows:
    print(row.group.claude_project_id, row.cost.amount)
```

`cost_code` is an example key of a project tag, the label your organization puts on a project, so substitute your own. The SDK fetches each page for you, which means the `for` loop visits every row. Use the latest SDK and an Analytics API key with the `read:analytics` scope.